A connection to `api.keenable.ai` and a pair of research skills are what a Claude user receives from one marketplace plugin. The connection is handled by a connector called Keenable, while the skills are named `keenable-web` and `keenable-deep-research`. These three pieces form the contents of the Keenable plugin, which provides web search and clean page extraction.